1Password for Claude is an integration for macOS users that lets Claude finish tasks with a sign-in step. It works with Claude in Chrome, the browser extension through which Claude reads, clicks, and navigates websites. When a login is needed, 1Password fills the credential directly on the page, and Claude never sees the password or the one-time code. For organizations on Team and Enterprise plans, the integration is off by default, so members can't use it until it has been enabled for the organization.